**Risk register entries: threats left open by a Claude Enterprise MCP tunnel's TLS session**

Scope: the TLS session is the encryption between Anthropic and our proxy inside the MCP tunnel. On that single hop it already keeps intermediate systems from reading or modifying MCP payloads and rules out misdelivery to another customer's proxy through a routing fault. The entries below are not covered by it.

| ID | Risk | What the attacker needs | Result |
| --- | --- | --- | --- |
| R1 | Impersonated proxy through tokens | A connect token and a setup token | The attacker adds their own certificate authority (CA) |
| R2 | Impersonated proxy through a key | A connect token and the private key of our CA or our server certificate | Anthropic trusts the attacker's proxy |
| R3 | Impersonated proxy through an account | The claude.ai session of an Owner or Primary Owner | The attacker creates both tokens |
| R4 | Compromised content delivery network (CDN) | Control of Anthropic's CDN | It steals both tokens in transit or an Owner's session, adds a CA, and receives our requests |
| R5 | Lost requests | A position between Anthropic and our proxy | Traffic is dropped |

**Impact.** R1, R2 and R3 each suffice alone for an attacker to read our requests, with the OAuth tokens inside them. R4 ends the same way. A CDN that merely forwards or logs this hop is a different case, and the session does shield requests from it.

**Response.** When both tokens, a private key, or an Owner's account may be exposed, we follow the tunnel compromise response. When only one kind of token may be exposed, we follow the leak response.